**Managing Adobe Experience Manager Content from Claude**

Adobe Experience Manager, abbreviated AEM, appears in the Claude marketplace as a plugin. The listing carries the line "Manage your Adobe Experience Manager content" and an "Add to Claude" option, which is how the plugin is added to Claude.

The capabilities that the marketplace listing describes fall into two groups. One group concerns pages and content fragments. According to the listing, a user can create them, edit them, search them and publish them in AEM. The user does this by describing what is needed, in place of navigating the AEM user interface.

The other group concerns assets and their renditions. The listing says that the plugin can search for assets in AEM and generate renditions of them, and it names several specific image tasks. A user can resize an image or convert it. A user can find and apply Smart Crop. A user can also create a channel-specific rendition intended for social and marketing channels.

One condition covers both groups of work. The listing states: "All changes respect your AEM permissions." By that statement, a change requested through the plugin is bound by the permissions the user holds in AEM, whether the request is to publish a page, edit a content fragment or produce a rendition for a social channel.